Sofia, who administers Claude API access for an architecture firm, sent a delete for a registered bucket, then heard that a project team wanted it back. The record still exists, so she wonders whether a Workspace can simply use it again.

The answer is in the status of the External Storage object, the Claude API's beta record (`anthropic-beta: efs-2026-10-01`) of a bucket in the organization's own cloud account. Storage in the `draining` status has no Workspace attached and carries `removal_started`, which defaults to false.

```json
{
  "status": {
    "type": "draining",
    "healthy": true,
    "last_checked_at": "2024-10-30T23:58:27.427722Z",
    "removal_started": true
  }
}
```

While `removal_started` is false, a Workspace can attach the storage again. It turns true once a delete has started removing the storage, and that can't be undone. If Sofia sees the status above, the storage can't be attached anymore, and sending another delete finishes the removal.